A food-truck locator's Go backend has received a reply in which Claude asks for a map lookup. The developer can see the request but needs to read its arguments, run the right function and package the answer.

In the Anthropic Go SDK, such a request is an `anthropic.ToolUseBlock`. `block.Name` says which tool to run, the raw JSON arguments come from `variant.JSON.Input.Raw()`, and `anthropic.NewToolResultBlock` wraps the output.

```go
toolResults := []anthropic.ContentBlockParamUnion{}
for _, block := range message.Content {
	switch variant := block.AsAny().(type) {
	case anthropic.ToolUseBlock:
		var response interface{}
		switch block.Name {
		case "get_coordinates":
			var input struct {
				Location string `json:"location"`
			}
			err := json.Unmarshal([]byte(variant.JSON.Input.Raw()), &input)
			if err != nil {
				panic(err)
			}
			response = GetCoordinates(input.Location)
		}
		b, err := json.Marshal(response)
		if err != nil {
			panic(err)
		}
		toolResults = append(toolResults, anthropic.NewToolResultBlock(block.ID, string(b), false))
	}
}
```

`GetCoordinates` is the app's own function. Its result is marshaled to JSON and passed along with `block.ID`, the identifier of the tool request.